`memory_store.created` is the Claude Managed Agents (beta) webhook event for a new memory store, and it has two origins. It fires when you create a store yourself, and it also fires when an Anthropic-operated process clones one of your existing stores. Its companion, `memory_store.archived`, fires when a store is archived. Archiving a store that is already archived emits nothing. An endpoint receives either event only if it is subscribed to that type.